**Q: What does `deleted_credentials_unknown: true` mean on a profile deletion event?**

That flag appears on the `ccr_agent_proxy_profile_deleted` activity, which the Compliance API (`GET /v1/compliance/activities`) returns when a Claude Code agent proxy profile is deleted. A true value says that the number of credentials deleted with the profile could not be determined. Two things follow: `deleted_credential_count` is 0, and no per-credential `ccr_agent_proxy_credential_deleted` activities were emitted for the deletion. The deletion may still have destroyed credentials, so the zero and the missing events are not evidence that none were removed.

```json
{
  "type": "ccr_agent_proxy_profile_deleted",
  "deleted_credential_count": 0,
  "deleted_credentials_unknown": true
}
```

The flags `deleted_destinations_unknown` and `deleted_rules_unknown` work the same way for destinations and rules.